**Locked-down containers and their credentials in MCP Tunnels**

MCP Tunnels, a private beta feature, lets Claude call MCP servers inside a private network. Its reference Docker Compose deployment defines three services: `setup` for provisioning, `cloudflared` for Cloudflare's tunnel agent, and `mcp-gateway` for the MCP Gateway that routes requests to servers. All three share this block:

```yaml
user: "65532:65532"
read_only: true
security_opt:
  - no-new-privileges:true
cap_drop:
  - ALL
```

These lines give non-root execution as UID 65532, a read-only filesystem, no privilege escalation and no Linux capabilities. Images are pinned by SHA256 digest. The gateway service also sets `stop_grace_period: 30s`, which should equal the gateway config's `shutdown_timeout`, the wait time for in-flight requests during graceful shutdown.

Running as UID 65532 matters for troubleshooting. If that user cannot read the certificate files, the TLS handshake can fail, so file readability is one of four checks on Compose. The other three are that the server certificate has not passed its 90-day validity, that its subject alternative name (SAN) matches `*.<tunnel-domain>`, and that the CA certificate is registered with Anthropic via the API.

cloudflared receives its tunnel token through the `TUNNEL_TOKEN` environment variable, which shapes how rotation works. The operator raises `--token-version` in `docker-compose.yaml` (it starts as `--token-version=1`), re-runs setup with a fresh API token, exports the new tunnel token and brings cloudflared up again:

```shell
read -rs API_TOKEN && export API_TOKEN
docker compose run --rm setup
export TUNNEL_TOKEN=$(sudo cat tunnel-data/tunnel-token)
docker compose up -d cloudflared
```

The API token must be revoked once rotation completes.